A scientist who wants their work judged by a nonstandard metric needs to make a case for it in order. The argument opens with why the usual metrics fall short, moves to a clear definition of the new metric, supplies a two-axis value creation index, and ends by placing the project's scores on both axes. This four-step procedure comes from Phase 4 of the Optimization Function Selection reference in the scientific-problem-selection skill, which ships in Anthropic's bio-research plugin.